**Q: Our Linux Zoom integration has been running for a while, and I'm reviewing how it reacts to state changes like people reconnecting or sitting in the waiting room. What should a reviewer look for?**

Three things, per the event/state handling check in the Meeting SDK Linux preflight runbook that ships with the Zoom plugin for Claude in Anthropic's knowledge-work-plugins repository. Meeting and session state changes should be correlated with participant identity and role. Reconnect and waiting-room transitions should be handled explicitly. And callback, promise and event handlers should be idempotent, meaning that running one again has no additional effect, which the runbook recommends in order to avoid duplicate actions.